Giving Cowork to a marketing team while withholding it from others in Claude Enterprise takes two layers of settings. Custom role permissions, already set up and applied to members on the "Custom" role, decide who can use the feature. A second setting only opens the feature up so that roles can grant it, so it reads as "available for role-based assignment" rather than "on for everyone." That second setting is the feature's organization-level toggle in Organization settings.